**Is 512 the maximum number of skills per server?**

*I remember MCP skills having a 512 cap. Our catalog has a few thousand skills, so do we need to split it across servers?*

You don't, because 512 counts files within one skill. SEP-2640, the MCP Skills Extension proposal (created 2026-04-23, status Final), sets limits of 512 resources and 16 MiB per skill, which bound a host's exposure to a single skill. They say nothing about how many skills a server may serve or how many a host must accept. A listing returned by `skills/list` may be arbitrarily large, and that is one reason hosts retrieve skill files only on demand instead of downloading a whole catalog.